**`app.openLink` in MCP app widgets**

`app.openLink({ url })` opens a URL in a new browser tab, with the host mediating. Anthropic's `build-mcp-app` skill marks this `@modelcontextprotocol/ext-apps` method as required for any outbound navigation from an MCP app widget, because the iframe sandbox the widget runs in blocks both `window.open()` and `<a target="_blank">`. Anchors in rendered HTML are handled by intercepting the click, cancelling the default action and passing the link's `href` to the method.

```js
await app.openLink({ url: "https://example.com/cart" });

card.querySelector("a").addEventListener("click", (e) => {
  e.preventDefault();
  app.openLink({ url: e.currentTarget.href });
});
```